The unlink endpoint and `auth.claude.com` are the two back-end routes for unlinking a customer in Claude Platform OAuth linked billing (beta), and each has its own credential.

| Route | Credential |
| --- | --- |
| Unlink endpoint | The access token of the app's operator service account, from Workload Identity Federation |
| `auth.claude.com` | The app's client authentication |

For the unlink endpoint, the token must come from a federation rule with the `workspace:developer` scope, which is the default scope.